A developer building a finance team's export tooling needs the exact identifier for the report that sets what tokens cost against what they are worth now, and wants to know which fields it contains.

In TRES Finance that is the Revaluation report. The tres-report-advisor catalog in the TRES Finance plugin for Claude Code gives its API type as `REEVALUATION`, spelled with a double E, unlike the report's display name. It belongs to the Reconciliation Reports category and has a single tab, raw_data.

Its key columns are Asset Name/Symbol, Wallet Name, Cost Basis ($), Fair Market Value ($), Unrealized Gain/Loss ($), Impairment ($), Impairment Recovery ($) and Accounting Standard. The catalog lists Cost Basis Stack Per Wallet as the related report for lot-level detail and Asset Balances for current fair values.